Priya, a firmware developer, works on a laptop but keeps her repository on a lab build server. She uses Claude Desktop to connect to that server over SSH, and she assumes that every connected tool and automation script still runs on her laptop, as it did when she worked on local folders.

That assumption no longer holds. In a Claude Desktop SSH remote session, the Claude Code engine runs on the SSH host (the build server) rather than on the device (her laptop). This changes where MCP servers, which supply Claude's extra tools, and hooks run. It also changes which of their files and secrets reach the host. Before relying on a tool, Priya should check how it was added: managed MCP servers stay on the device, while a local server that she added under **Settings > Developer** runs on the host.